# How to configure a service-account pilot of Claude Desktop on 3P on Google Cloud's Agent Platform

A service-account key is the simplest way to start a proof of concept of Claude Desktop on 3P with Google Cloud's Agent Platform (formerly Vertex AI). The key file is a long-lived secret that must be on each device, so it is not recommended for a broad rollout.

1. On an evaluation device, choose **Developer > Configure Third-Party Inference…** to open the in-app configuration window.
2. Go to the **Connection** section and set **Inference provider** to **Vertex AI**.
3. In the **Vertex AI credentials** card, set **Credential kind** to **Cloud vendor profile**, the kind for a service-account key. The other kinds belong to other approaches: **Interactive sign-in** (in-app Google sign-in), **Workforce Identity** (in-app Workforce Identity sign-in) and **Helper script** (a credential helper).
4. Enter the GCP project ID and the GCP credentials file path, such as `/path/to/sa-key.json`. The Google OAuth fields are hidden for this kind, and the Vertex AI base URL is optional.
5. Enter the GCP region. A single region such as `us-east5` is valid, as are the `eu` and `us` multi-regions and `global`. Multi-regions and `global` use a different endpoint host, so check any hostname-based egress allowlist.
6. Under **Models**, add at least one **Model list** entry with the publisher model ID, for example `claude-sonnet-5`.
7. Click **Test connection**. With **Cloud vendor profile**, the button sends a short test request to a model from the **Model list** through the app's Claude Code runtime. No other credential kind gets a test request to Google Cloud from this button, and earlier releases send none at all.